**Q: A setup guide for Claude Desktop on third-party says to put an environment variable in "Claude Code managed settings." Can I just add it to the Claude Desktop configuration we already push out?**

No, they are two different things. Claude Code managed settings are an administrator policy for Claude Code itself, kept separate from your Claude Desktop configuration. When a guide for Claude Desktop on third-party (3P) asks for a key or an environment variable in those settings, the key goes into Claude Code's policy. Where you deploy it depends on the guide: put it on the device, the SSH host, or the Windows Subsystem for Linux (WSL) distribution that the guide names.